The operations director of a professional services firm must plan an AI rollout across six teams. She doesn't know each team's daily work well enough to say where an assistant would help.

Stefan Mandaric, co-founder and CTO of the AI-native law firm Moritz, put that question to Claude Tag, which is Claude working in Slack with connectors to a team's tools. According to Anthropic's Claude Tag guide for startups (November 13, 2026), he asked Claude to recommend use cases for each team. Fifteen minutes later it had read the firm's Slack channels, Linear issues, Notion SOPs, Drive and Metabase dashboards, and it had published 25.

Mandaric reported the outcome: "18 of 25 worked with no further setup. That became our rollout plan." Those counts are Moritz's own, and they came after Claude had read five kinds of company material.